**Q: Which flag disables `metadata.user_id` on self-hosted Claude Managed Agents? Our proxy doesn't accept the field.**

No such flag exists, because `metadata.user_id` can't be turned off. If the provider or a proxy rejects it, every model call fails, so your proxy has to accept the field.

What you control is the value. `inference.metadata.user_id` (`CMA_INFERENCE__METADATA__USER_ID`) holds one identifier that the server sends with every model call. Leaving it unset doesn't remove the field: the server sends the label `cma-server` instead. The startup log prints the identifier that you set, so pick one that you're happy to see there.

The setting applies to the `anthropic` and `foundry` providers, and to `gateway` with `format: anthropic-messages`.